# Generated code and hand-written changes in the Anthropic SDK for C#

Most of the Anthropic SDK for C#, kept in the GitHub repository anthropics/anthropic-sdk-csharp, is generated code. This means that a program, the generator, produces it, and each run of that program is a generation. The repository's CONTRIBUTING.md explains what this arrangement means for someone who edits the code by hand.

A manual modification is not lost at the next generation, because modifications are persisted from one generation to the next. The guide attaches a warning, however: a manual patch may result in a merge conflict with changes that come from the generator. A merge conflict is a clash between two sets of changes to the same code. One part of the repository is outside the generator's reach, since the generator will never modify the contents of the `examples/` directory.

Documentation follows a different route from code. The documentation for the SDK lives at platform.claude.com/docs/en/api/sdks/csharp, and the way to suggest a change to it is to open an issue.

Contributions also come with a licensing term. CONTRIBUTING.md states it in one sentence: "By contributing to this repository, you agree that your contributions are licensed under the Apache License, Version 2.0". The license itself is in the repository's LICENSE file, and the README names the same license for the project.